A code-review bot on the Claude API sends a repository's style guide and core files along with each pull request. Last week its maintainer turned on caching for that shared material. Now he wants proof that it works, and he wants to know how close Monday's merge rush comes to the ceiling on what the bot can send per minute.

One chart in the Claude Console covers both questions. On the **Usage** page, **Rate Limit - Input Tokens** shows three metrics for a given rate limit (for example, for each model):

* the hourly maximum of uncached input tokens per minute
* the current input tokens per minute rate limit
* the cache rate, meaning the percentage of input tokens read from the cache

The cache rate tells him how much input is being served from the cache. The distance between the hourly uncached peak and the limit is his room to grow.